**Briefing: time savings four startups reported with Claude Tag**

The accounts below come from "The Claude Tag guide for startups," dated November 13, 2026, for which the authors spoke with eight startups. Claude Tag places Claude in Slack channels, where teams assign it work by mentioning @Claude.

**Orderful (EDI platform): about two days.** Support for the 753 document type was missing from the web app and stuck in the backlog while one large retailer's shipments were delayed. Once a PM tagged Claude, it requested real examples and drafted a pull request. By the next morning it had also filed a ticket and opened a second pull request for the 754, the retailer's response. Both reached production roughly two days after the Slack exchange.

**Valence (AI coach Nadia): under an hour.** A client urgently wanted a customization. Claude checked the code and, together with an engineer, confirmed that no code change was required. A teammate had a solution ready for the client in less than an hour.

**Moritz (AI-native law firm): minutes.** Staff from the CEO to paralegals ask Claude first. Questions that had required up to 30 minutes of Slack searching get answered in under two. The end-of-shift update, drafted from the day's threads, shrank from about an hour of assembly to a five-minute edit. Stefan Mandaric, co-founder and CTO, said a firm working across 44 countries produces hundreds of one-off questions a month, which Claude Tag answers from Slack history with links.

**Campfire (AI-native ERP for finance teams): answers in the moment.** Its CX, or customer experience, channel "exploded in popularity." Sales uses it to validate functionality during prospect conversations instead of having to "ping 10 different people." Nancy Jin, AI engineering manager, said: "Claude Tag basically acts as our central knowledge base."